Some pipelines receive images from an upstream system and must send them to the Claude API as they are. Claude's pixel coordinates refer to the image after server-side resizing, so they may not line up with the uploaded file. The fix is to rescale afterwards: work out the dimensions Claude processed, divide by them for normalized values, and multiply by the original dimensions to land on the original. In Python, your own helper `resized_size` supplies those dimensions.

```python
import math

def resized_size(width, height, max_edge=1568, max_tokens=1568):
    # High-resolution tier: max_edge=2576, max_tokens=4784
    def fits(w, h):
        cols, rows = math.ceil(w / 28), math.ceil(h / 28)
        return (cols * 28 <= max_edge and rows * 28 <= max_edge
                and cols * rows <= max_tokens)

    if fits(width, height):
        return (width, height)
    if height > width:
        h, w = resized_size(height, width, max_edge, max_tokens)
        return (w, h)
    ratio = width / height
    lo, hi = 1, width
    while lo + 1 < hi:
        mid = (lo + hi) // 2
        if fits(mid, max(round(mid / ratio), 1)):
            lo = mid
        else:
            hi = mid
    return (lo, max(round(lo / ratio), 1))
```